An owner who wants the month's books checked against what the payment processors settled, followed by a P&L explanation in plain English and a close packet (an xlsx file plus a one-page PDF), is describing the job of one skill in Anthropic's small-business plugin. It works with MYOB, NetSuite, QuickBooks, Xero or Zoho Books on the ledger side and PayPal, Shopify, Square and Stripe on the settlement side, and it flags suspicious duplicates, missing receipts and transactions needing attention. That skill is month-end-prep, found in the anthropics/knowledge-work-plugins repository on GitHub.